**Our login provider goes into maintenance pretty often. Will people using Claude Code through the Claude apps gateway get kicked off each time?**

People who are already signed in keep working until their session's `ttl_hours` lifetime runs out. While your identity provider (IdP) is down, new logins to the Claude apps gateway fail. A session refresh attempted during that window receives a try-again answer, and it succeeds once the IdP is back. For an IdP with frequent maintenance windows, set a longer `ttl_hours`. The same lifetime also bounds how long a disabled developer's session can last after the IdP refuses their next refresh, so consider that when you choose the number.